A junior banker, short on time, plans to paste a block of table markup and a few arrow definitions straight into a slide file to build a new page quickly. The PowerPoint XML Reference of the pitch-deck skill in anthropics/financial-services rules this out.

Under the heading "NEVER use direct XML for", it lists three things. The first is creating tables from scratch, because relationship management is error-prone and will likely corrupt the file. The second is initial shape creation, because of the risk of shape ID collisions; each shape on a slide needs its own ID. The third is anything that can be accomplished through python-pptx, the Python library for PowerPoint files.

The banker's plan hits the first two directly. The route the reference prescribes is to create the table and the shapes with python-pptx, and to keep XML edits for properties that python-pptx doesn't expose.